The system-role message is an alternative to editing the top-level `system` parameter of a Claude API request. It is a `{"role": "system", ...}` entry appended to `messages`, and it delivers an operator instruction that arrives after a conversation has begun. Its advantage is that the cached prefix, the opening portion of the request that prompt caching reuses, stays exactly as it was. Changing `system` alters bytes inside that prefix, and any byte change invalidates everything after it. The feature is model-gated: a model without support answers with a 400 error.